**Discovery timelines shortened by months**

Cutting months from a discovery timeline is the change that research teams could see within half a year, if AI agents take on the work of synthesizing decades of literature and surfacing novel targets. The scenario is Anthropic's projection of what an organization might become. It appears in "AI-first enterprises that reshape life sciences," the closing vision of the Enterprise AI Transformation Guide for Life Sciences.